**Q: I remember agent proxy profiles having an "all repositories" mode. Can we still give a profile `access_mode` "all"?**

No. The value "all" is legacy. It comes from policies created before per-repository grants were required, and it can no longer be assigned.

The field appears in each `github_access` entry of the Compliance API's `ccr_agent_proxy_profile_created` activity, where it states how a Claude Code agent proxy profile is granted repository access for one GitHub App installation. It has three values:

- "none" grants no access.
- "list" grants exactly the repositories in `repos`, plus those in `read_only_repo_ids` for reading only.
- "all" is the legacy value.

With "list", check both fields, because `repos` alone leaves out the read-only repositories.